Two people share the visual work at a small clothing brand: one assembles social graphics, the other lays out the web shop's pages. They want to know which creative tools come already set up in the plugin their manager plans to install.

The marketing plugin in Anthropic's GitHub repository anthropics/knowledge-work-plugins groups such tools under the Design category, whose placeholder in plugin files is `~~design`. Two MCP servers, the connectors that attach outside tools, are included for Design: Canva and Figma. Adobe Creative Cloud is named as another option. The placeholder means whatever design tool the user connects, so the pair is not limited to the two pre-configured servers, and any MCP server in the category works. The manager installs the plugin with these commands:

```bash
claude plugin marketplace add anthropics/knowledge-work-plugins
claude plugin install marketing@knowledge-work-plugins
```